While writing a thin HTTP wrapper for her startup's deployment scripts, Lucía has to decide which Anthropic-specific headers her upload function should let callers pass when they send a folder of instructions to Claude.

The Claude API's Create Skill endpoint (`POST /v1/skills`, in beta) accepts three, and each is optional. `anthropic-version` is a string, such as `2026-10-21`. `anthropic-beta` is an array of AnthropicBeta values. `anthropic-workspace-id` is a string. Lucía gives her function three optional arguments to match, with a list type for the beta values and plain strings for the other two. A call to Claude Platform on AWS shows two of them in use:

```bash
curl https://aws-external-anthropic.$AWS_REGION.api.aws/v1/skills \
    -H 'Content-Type: multipart/form-data' \
    -H 'anthropic-version: 2026-10-21' \
    -H "Authorization: Bearer $ANTHROPIC_AWS_API_KEY" \
    -H "anthropic-workspace-id: $ANTHROPIC_AWS_WORKSPACE_ID" \
    -F 'files[]=@/path/to/file'
```